**Checking whether a Claude Code teammate actually shut down**

In an interactive lead session of a Claude Code agent team, the line `<name> has shut down.` confirms that a teammate approved a shutdown request. Look for it before acting on a refused shutdown approval in the lead, because Claude's turn carries on after the refusal and Claude is told to send a `shutdown_request` instead. Should the teammate still be running, tell the lead at its prompt what you want, such as `Ask the researcher teammate to shut down`. The refusal in question reads `Only a teammate can approve a shutdown request`.